**Deciding whether to watch "Building Claude Commerce Agents"**

Anthropic offers the webinar "Building Claude Commerce Agents" on demand. The questions below help a team judge whether its content matches the team's work.

*Does the team work in retail, travel, telecom or entertainment?* Those are the four industries whose reference implementations of commerce agents the webinar covered. A travel company and a telecom provider would each find their own sector on that list, as would a retailer or an entertainment business.

*Is the team building for consumers or for merchants?* Either case is in scope. Ali Shazal, who works in Applied AI at Anthropic, used the session to walk through Anthropic's new blueprints, and those blueprints address both consumer agents and merchant agents.

*Is the team still at the starting point?* One stated aim of the webinar is to teach how to begin with the harnesses, the patterns and the guardrails for these consumer and merchant commerce agents.

*Is deployment the main concern?* Patterns of successful deployment form a separate item among the things the webinar teaches.

*Is the team still choosing what to build?* The webinar also teaches key use cases, spanning industries and applications.

*Whose perspective does the session offer?* Besides Shazal, the webinar features Nick Hernandez, GTM (go-to-market) Lead for Commerce at Anthropic. According to Anthropic's description, Shazal's advice comes from his experience working with teams building these experiences on frontier AI.